File edits requested by Claude Opus 5.5 never take place in a recipe publisher's Python agent. The agent controlled a desktop typesetting program without trouble, and the problem began when the team also declared the text editor tool so that Claude could fix source files.

The cause is the filter that picks out desktop calls. With the computer use toolset (`computer_toolset_20260801`) on the Claude API, a block in `response.content` is a computer call when two things hold: `block.type == "tool_use"` and `block.toolset_name == "computer"`. Simple code skips everything else:

```python
for block in response.content:
    if block.type != "tool_use" or block.toolset_name != "computer":
        continue
```

That `continue` is safe only while the computer toolset is the sole declared tool. With a second tool in the `tools` array, its calls are discarded at this line too. The team should route those `tool_use` blocks to their own handler here.